To read whether Anthropic has restricted or banned a Claude API user profile, a request must not opt in to an older user profiles beta. Opting in strips `enforcement_actions` and `enforcement_status` from responses, and filtering a profile list by `enforcement_status[]` fails with a `400`. Inspect the `anthropic-beta` header for `user-profiles-2026-09-04` or any user profiles beta before it, and remove that value.